Approving a marketing claim for publication is a legal act, so a user configured as Non-lawyer is asked whether an attorney has reviewed the copy before it can be cleared. Only an explicit yes allows Claude to proceed to "Ready to ship: Yes"; a no leads instead to a one-page brief for an attorney. "With changes below" and "No — rewrite needed" skip this gate, since they approve nothing and are only review calls. The rule is part of the marketing-claims-review skill, in the product-legal plugin of Anthropic's claude-for-legal repository.